A pharmacy-supply ordering bot prepares its "connect your account" destination when the settings page loads. Buyers who leave the tab open over lunch, or click a second time, can't get through the approval.

The cause is the lifetime of a `request_uri`. In Linked billing, a Claude Platform OAuth beta, your back end sends a pushed authorization request (the approval's details, posted server-side to `auth.claude.com`) and receives a `request_uri` that works once and expires after 10 minutes. Send a new pushed authorization request for each click, then redirect the browser with `client_id` and `request_uri` as query parameters. In Python, where `response` is the reply to that request:

```python
from urllib.parse import urlencode

CLIENT_ID = "clid_01ABcDeFgHiJkLmNoPqRsTuV"

query = {"client_id": CLIENT_ID, "request_uri": response.json()["request_uri"]}
approval_url = f"https://auth.claude.com/oauth/authorize?{urlencode(query)}"
```

Replace the sample client ID with the one on your app's page in the Claude Console.